An editor on a research desk keeps receiving notes whose titles tell a busy reader nothing about what happened. He wants a standard to hand back to the writers. The best-practices guide of the earnings-analysis skill, part of the earnings-reviewer plugin in Anthropic's anthropics/financial-services repository, supplies one through examples.

A good headline names the company and the quarter, states the key takeaway or driver, and gives the view, such as the rating action or the price target (PT). One of its good examples reads "Apple Q1 FY24: Services Beat, iPhone Miss - Mixed Quarter, Lowering PT to $185".

Three headlines are listed as bad, each with a reason. "Nike Quarterly Update" is too generic and has no takeaway. "Company Reports Earnings" states the obvious and offers no analysis. "Q3 Results Analysis" has no company name and no view.